**Mind maps, org charts, ERDs and sequence diagrams from Claude**

A mind map, an org chart, a sequence diagram and an entity relationship diagram (ERD) each have a dedicated creation tool that Claude can use. The mind map tool is `lucid_create_mind_map` and the org chart tool is `lucid_create_org_chart`. Sequence diagrams go through `lucid_create_sequence_diagram`, while ERDs go through `lucid_create_erd`. All four appear in the tool list of the Lucid connector in the Claude marketplace.